Studying the Model Context Protocol (MCP) through the "Learn the products" group on Claude Academy takes 2.5 hr of listed time if both of its MCP courses are taken. Each of them carries a completion badge and a single quiz. The 1 hr course of 10 lessons is "Introduction to Model Context Protocol", and the 1.5 hr course of 11 lessons is "Model Context Protocol: Advanced topics".